**Q: Batch job against the Claude API died overnight with `overloaded_error`. Did I send too much at once, and is it safe to run the failed items again?**

Yes, you can run them again. `overloaded_error` is the error type for HTTP status 529, and it means the Claude API itself is temporarily overloaded. It is a retryable error, so the failed items can be resent. Sending too many requests has its own code, 429 `rate_limit_error`, and an invalid request format returns 400 `invalid_request_error`. A 529 is neither of those: it describes a temporary condition of the API. Have your job treat status 529 as a reason to retry the request, not as a reason to mark the item permanently failed.